YMCA South Australia deliberately phased its implementation of Claude. Personal adoption came first, to prove value. An organizational rollout followed, with SSO (single sign-on) enforcement and domain capture. After that came ongoing infrastructure work, which includes custom skills, MCP (Model Context Protocol) integrations and an AI Acceptable Use Policy. The nonprofit uses the Claude for Nonprofits product.